Two people share responsibility for the code-review agents at a software consultancy. One currently forwards warnings to the other by hand, and he has just copied `Dana Ortiz <dana@example.com>` from his address book to fix that.

On a self-hosted Claude Managed Agents server, `mail.recipients` (environment variable `CMA_MAIL__RECIPIENTS`) lists the addresses that get every alert from risk detection, the feature that emails about high-risk sessions and paused agents. Each entry is a bare address with no display name, so Dana's name has to go:

```yaml
mail:
  host: smtp.example.com
  from: cma-server@example.com
  recipients:
    - alerts@example.com
    - dana@example.com
```

Every email goes to all listed addresses, and each recipient sees the others. The setting is required and has no default. On Docker Compose or Kubernetes he edits the settings file, restarts the server, and sends each recipient a test with the `check-mail` command.